**The region value: how an SDK client picks its endpoint type**

The region value given at client creation selects one of three endpoint types on Claude Models on Google Cloud (Google managed): global, multi-region or regional. In Python it is the `region` argument of `AnthropicVertex`:

```python
from anthropic import AnthropicVertex

client = AnthropicVertex(project_id="MY_PROJECT_ID", region="global")
```

A cURL request has no client object. There, the endpoint type determines two parts of the URL, namely the host and the `locations` segment.